**Q: Opus 4.8 is the newer model, so it must cost more than Opus 4.7, right?**

No. Anthropic kept the price of Claude Opus 4.8 the same as that of Claude Opus 4.7. Claude Opus 4.8 costs $5 per million input tokens (the text sent to the model) and $25 per million output tokens (the text the model writes back). An output token therefore costs five times as much as an input token.

As a worked example at those rates, a workload that sends 2 million input tokens and receives 1 million output tokens comes to $10 for input plus $25 for output, or $35 in total. The same token counts cost the same amount on Opus 4.7.